A hobbyist with a spare GPU is building meaning-based search for a tabletop gaming wiki and would like to run the vector model on that machine. He created storage for 1024 numbers per page, copying a setup written for `voyage-4`.

Anthropic has no embedding model, but Voyage AI by MongoDB publishes `voyage-4-nano`, an open-weight text embedding model under the Apache 2.0 license. He downloads it from Hugging Face (`voyageai/voyage-4-nano`) and runs it himself. Self-hosting is the route because the Atlas Embedding and Reranking API does not serve this model.

His storage plan needs a second look. Whereas `voyage-4` defaults to 1024 dimensions, `voyage-4-nano` defaults to 2048. He can size the column for 2048 or choose the 1024 option, since 256, 512, and 1024 are the other supported dimensions. The context length is 32,000 tokens.